Since `node -e` can run anything, a shell scoped to `Bash(node:*)` makes an injection more costly but does not contain it. The README of the Claude for Healthcare contracts skill admits this about one of its reader agents and advises preferring the MCP path where a user has it. The scoping does refuse a `curl` or `rm` planted in a poisoned contract, and ToolSearch is withheld. The agent on this knowingly weaker path is `documents-reader-cli`.